If the URL of a Claude Managed Agents (beta) webhook endpoint resolves to an IP address that isn't public at the time Anthropic connects, the endpoint is switched off right away. No period of sustained failure has to pass first. The endpoint becomes `disabled`, and its machine-readable `disabled_reason` reads `auto-disabled: endpoint URL resolved to an invalid address`.